**Design note: why a nonprofit's Claude policy should be short, partial and positive**

An AI use policy tells a nonprofit's staff what they may do in the organization's Claude account on the Team or Enterprise plan. Four design choices shape a workable first version.

**Short and revisable.** Having no written AI policy yet is normal. The first version should be brief and treated as a living document. It can be brief because the organization's existing confidentiality rules still apply, and the new policy mostly explains how they carry over to Claude.

**Partial on purpose.** One pass shouldn't try to cover every team and scenario. The clearest need comes first, such as a single program team, a single type of data, or a single connector, which is a link between Claude and another system like Slack or Gmail. Coverage grows when staff bring new use cases and when Claude changes. Organizations that hold out for one comprehensive document stall, and a product update would reopen that document regardless.

**Built from staff input.** Staff answer a check-in before drafting begins, so the policy addresses their real questions in their own words. It asks what they already use AI for at work, what they would want to use it for if they knew it was OK, and what type of data they want to use with AI. An optional field collects anything else.

**Encouragement first.** Those answers feed the policy's second section, which sorts uses into encouraged, ask-first and off-limits. Wanted uses lead and the not-permitted list stays short, since staff read a long list of limits as a warning and stop bringing ask-first requests.